Level 2 in the asset-comps skill (Anthropic's anthropics/life-sciences repository) means important context and moderate research. It holds Phase II programs, adjacent mechanism programs at Phase II or later, and baseline standard-of-care (SOC) therapies. Baseline SOC means treatments the subject asset, the drug being analyzed, would be added to or used after, such as methotrexate in rheumatoid arthritis, plus approved drugs now little used. Older generics tried before newer drugs, such as modafinil in narcolepsy or allopurinol in gout, stay at Level 2 unless they share the subject asset's target or mechanism, which makes them Level 1 as target-specific SOC.